**I'm new to Claude plugins. Inside Pagespool's Markdown to Word plugin there's an item called markdown-to-word. What situations is that piece meant for?**

Its description names two. The first is when someone wants text as a Word document (.docx) that they can edit. The second is when someone wants text as an EPUB book for an e-reader such as a Kobo or Kindle. On the input side, the `markdown-to-word` component covers Markdown the person already has, with notes and a README among the examples given. Someone with a project README who wants an editable Word version fits the first case, and someone who wants their notes on a Kobo fits the second.